**Why do I only get 100 records back from the compliance activities endpoint? We have way more than that.**

One hundred is the default for the `limit` query parameter of `GET /v1/compliance/activities` in the Claude Compliance API. You can set `limit` to any number from 1 up to 5000.

```
GET /v1/compliance/activities?limit=5000
```

Treat `limit` as a ceiling on the number of results rather than a promised count. A response may hold fewer activities than you asked for while `has_more` is `true`, so a short page doesn't mean you've reached the end. Keep sending the latest `last_id` as `after_id` until `has_more` is `false`.